**Can I point `worktree.baseRef` at my `develop` branch?**

Our team works off `develop`, so I figured I'd set Claude Code's `worktree.baseRef` to `"develop"` and have every worktree start there. That should work, right?

It won't. A branch name isn't a valid value for `worktree.baseRef`, the Claude Code setting that chooses the base for new worktrees. Only two values are accepted: `"fresh"`, for the repository's default branch on the remote, and `"head"`, for your current local `HEAD`.

When you need a worktree that starts from one particular existing branch, create it with git directly. Claude Code's periodic cleanup sweep leaves alone a worktree that you made with `git worktree add` outside `.claude/worktrees/`.